Under MCP's Enterprise-Managed Authorization, known in Okta as Cross App Access, Claude Desktop obtains a signed statement of the user's identity from the organization's identity provider and trades it at the MCP server's authorization server for an access token. A fresh statement is required for every token. Both the identity provider and the authorization server must support the mechanism. For a managed MCP server in Claude Desktop 20.10192.0 or later, the switch that enables it is **Auto-connect with your identity provider**, key `oauth.enterpriseManaged`.